Twenty-four hours is the window for reversing an applied change in Toffu, the plugin that connects Claude to ad accounts such as Google Ads, Meta Ads and LinkedIn Ads. A user who applies a proposed change and then wants it reverted has to act inside that period. The tool that performs the reversal is `undo_change`.